Halfway through refactoring a data pipeline, Amara sees an unexpected notice in Claude Code naming a different model from the one she began with. An administrator had removed her account's access to the original model in Amazon Bedrock while she was working.

Claude Code handles this on its own. When Amazon Bedrock rejects the session's model as unavailable to the account, Claude Code moves the session to another model so that work can continue. The message begins `Switched to <fallback> because <model> is not available`.

The outcome depends on configuration. Had Amara configured a fallback model chain, Claude Code would have switched to her configured fallback instead. With no chain, some sessions don't switch at all and the request fails, for example a session running on a pinned model.